# Code review: the `rmcp` import block of a Rust MCP server

**Change under review.** A pull request adds the imports for a weather server that speaks the Model Context Protocol (MCP), using `rmcp` 3.4, the Rust SDK crate. The server exposes tools, meaning functions an LLM can call with user approval.

```rust
use rmcp::{
    ErrorData, ServerHandler, ServiceExt,
    handler::server::{router::tool::ToolRouter, tool::schema_for_output, wrapper::Parameters},
    model::*,
    schemars::{self, JsonSchema},
    tool, tool_handler, tool_router,
    transport::stdio,
};
```

**Reviewer, on the paths.** These match the MCP weather tutorial. `ErrorData`, `ServerHandler`, `ServiceExt`, `tool`, `tool_handler` and `tool_router` come from the crate root. `ToolRouter`, `schema_for_output` and `Parameters` sit in three different modules under `handler::server`. Note also that `schemars` and `JsonSchema` are imported through `rmcp`.

**Author.** What is `Parameters` for?

**Reviewer.** It handles tool input. When a client calls a tool, it sends arguments, and `Parameters`, from `rmcp::handler::server::wrapper`, unwraps them.

**Author.** And `schema_for_output`, does it describe those same arguments?

**Reviewer.** No, it concerns the opposite direction. It lives in `rmcp::handler::server::tool` and builds the JSON Schema that a tool advertises for its results.

**Reviewer, on the last line.** `transport::stdio` brings in the transport for standard input and output. That makes this a STDIO-based server, so please confirm that nothing in the rest of the change writes to stdout, which would corrupt the JSON-RPC messages.

**Outcome.** Approved once the stdout check is done.